Marisa manages operations at a mid-sized logistics firm. She has spent a year typing questions into an AI chat window and copying the answers into her own files, and she wonders whether there is a different way to work.

Anthropic's guide on deploying Claude across an organization draws the distinction she is circling. Most AI tools until recently were conversational: you ask a question, and the tool provides an output inside a chat window. Agents change that relationship. The user describes an outcome, and the AI plans the steps, executes them and delivers something tangible across the user's files and tools.

According to the guide, coding agents paved the way, and functions beyond software engineering are now transforming their work by building specialized agents. For Marisa, the practical shift is to state the result she wants and let the agent plan and carry out the steps.